**Q: One tool call per turn, max. Possible with the Claude API while still letting Claude pick the tool?**

Yes. Set `disable_parallel_tool_use` inside `tool_choice` on the Messages API request. Here it is in the Anthropic Python SDK, where `tools` and `messages` are your tool definitions and conversation:

```python
response = client.messages.create(
    model="claude-opus-5-6",
    max_tokens=1024,
    tools=tools,
    tool_choice={"type": "auto", "disable_parallel_tool_use": True},
    messages=messages,
)
```

This asks for at most one tool call in each turn. The `auto` type leaves Claude to determine whether to call a tool or respond directly, so a turn may contain no call at all. The flag addresses parallel tool use, in which a single response can call several tools at once and contain multiple `tool_use` blocks.